**Q: Is Zoom's OAuth its own invention, or are there public specs I can read to understand it?**

There are public specifications. The OAuth flows guide of the Zoom plugin, in Anthropic's knowledge-work-plugins repository, states that Zoom OAuth follows three RFCs, the numbered standards documents hosted on the IETF datatracker:

- RFC 6749 is the OAuth 2.0 Authorization Framework: https://datatracker.ietf.org/doc/html/rfc6749
- RFC 7636 is PKCE, Proof Key for Code Exchange: https://datatracker.ietf.org/doc/html/rfc7636
- RFC 8628 is the Device Authorization Grant: https://datatracker.ietf.org/doc/html/rfc8628

In the guide's comparison of Zoom's flows, PKCE appears as an option for User OAuth only. Zoom's Device Flow, meant for TV and kiosk apps, is the one that uses a device code grant.